**I'd love to see how detailed a request can get. What sample prompts come with the Mapbox connector for Claude?**

Its Claude marketplace listing gives two. One asks for a 3D terrain map of the hike from Mount Fuji's base to its summit. Clicking "Fly through" carries the viewer along the trail to the top, and otherwise the map rotates slowly around the mountain. The other requests a five-day road trip that makes a big loop of New Zealand's South Island, starting and finishing in Christchurch. Each day appears as its own route, 3D terrain is turned on, and clicking a day shows an elevation profile. Both open with "Using the Mapbox connector,".